**What does `GoogleCloudBackend.fromEnv()` actually read?**

*I inherited a Java codebase that calls Claude Models on Google Cloud (Anthropic managed) and found this call. Is it only about credentials?*

It covers credentials and settings. In the Java SDK, `GoogleCloudBackend.fromEnv()` reads Application Default Credentials (ADC), Google's standard credential lookup, along with these environment variables:

* **Project ID:** `ANTHROPIC_GOOGLE_CLOUD_PROJECT`, then `GOOGLE_CLOUD_PROJECT`
* **Workspace ID:** `ANTHROPIC_GOOGLE_CLOUD_WORKSPACE_ID`
* **Location:** `ANTHROPIC_GOOGLE_CLOUD_LOCATION`, which defaults to `global` and should stay there
* **Base URL:** `ANTHROPIC_GOOGLE_CLOUD_BASE_URL`, otherwise derived from the project, location, and workspace ID

This is a point where Java differs from the other SDKs: you use `fromEnv()` when you want ADC and those variables picked up. For a service account key file, set ADC's `GOOGLE_APPLICATION_CREDENTIALS`.